An online marketplace runs 1,400 microservices, each in its own GitHub repository. A platform engineer generates one entry per repository to give Claude write access to all of them, and the request fails with status `400`.

The Claude Tag API, a beta limited to Claude Enterprise organizations, reports this as `repository_limit_exceeded`. In a Bundle, which groups the repositories, plugins and credentials for Claude, a list to which an update adds an entry holds at most 1000 entries. Rather than naming every service, the engineer can put an `owner/*` entry in `repositories`, the write access list, which grants a whole GitHub organization.

The same code has a second cause: the Bundle would hold access in more GitHub accounts, or to more repositories in one account, than a Bundle can. The message text tells the two apart. In both cases the remedy is to send a list within the limits.